Async tools address a limit of ordinary tool results on the Claude Messages API. When Claude makes several calls in one turn and async tools aren't used, none of that turn's results reach Claude until the slowest call returns. A file read that finished instantly is stuck behind a build that takes minutes. With the feature, the application answers the slow call right away with `status: "running"`, Claude keeps working, and the slow result follows when it's ready.